# Worked example: wrapping up a cloud session in Claude Code on the web

Priya is finishing a long cloud session on a data project. Each step relies on something that Claude Code 2.1.348 (December 15, 2026) added or changed.

She begins by typing `/memory`, a command that the release brought to some cloud sessions. Hers is one of them, and it lists the `CLAUDE.md` files that the session loaded.

Next she looks at the branch. The release improved cloud and Remote Control sessions on desktop and web to show how far a branch is behind its base, and when its pull request has new commits to pull. A teammate has pushed to the pull request, and the session shows that.

In the diff view, her notebooks have no content. The repository runs them through `nbstripout`, and the release made diff views blank for files that a repository's own git filters change. This applied to cloud, sandboxed and Remote Control sessions.

She then asks Claude to publish a 20 MiB report page with the Artifact tool. It fits, because the release raised the limit to 23 MiB for pages and files. The earlier limits were 16 MiB for pages and text files and 15 MiB for other files, so the page would have been too large.

Finally she copies the conversation, and the copy misses some messages. For this case the release added a Copy conversation button to some cloud and Remote Control sessions, and she uses it.